In Anthropic's Claude for Financial Advisors plugin, the estate-and-tax-brief skill limits the go-deeper directions Claude suggests after writing a household's brief to ones the run can actually deliver. If the estate platform never returned a document, that document is not offered as something to examine further. The CRM follow-up tasks of Step 8 count as a direction only when a CRM was actually reached. Where none was reached, the follow-ups stay off the menu entirely instead of being offered and then withdrawn.